Transaction integrity and audit trails have to be maintained when an AI agent connects to legacy financial systems, which calls for middleware, a layer that translates between those systems. Early agentic projects are better aimed at modern platforms offering APIs and standard protocols. Wherever an agent has no direct integration with a needed system, the choice is between such middleware and custom connectors, usually built with APIs or MCP (Model Context Protocol). This advice comes from Anthropic's October 30, 2025 article "Building AI agents for financial services".